**Amazon Bedrock additions in Ruby SDK 1.27.0 and 1.30.0**

Amazon Bedrock support in the Anthropic Ruby SDK received two features in April 2026. Version 1.27.0, dated 2026-04-01, added Bedrock API key authentication. Version 1.30.0, dated 2026-04-07, created the Bedrock Mantle client. The Mantle client was adjusted a week later, when version 1.34.0 (2026-04-14) made it use the auth header.